`honeycomb-investigator` is an agent in the Honeycomb plugin from the Claude plugin marketplace. It is meant for cases where the user needs an autonomous, multi-step investigation of a production issue using Honeycomb. One example in the agent's description has a user who received a PagerDuty alert about high latency.